Pixel-perfect screenshots on demand, DOM diffs, windowed console and network context, and Fullcapture behavior make up the session capture that an agent receives when it investigates a production session with this connector. Fullstory provides the capture. The product built on it is Subtext, whose Claude marketplace listing rates the capture as best-in-class and points readers to subtext.fullstory.com/docs/introduction to learn more.